# Questions and Answers: Keeping a Zoom Contact Center Integration Compatible

The answers below reflect the versioning and compatibility reference of the Contact Center skill in the partner-built Zoom plugin, a Claude plugin for building and debugging Zoom integrations published in Anthropic's knowledge-work-plugins GitHub repository.

**If the code has not changed, can the integration still fail?**
Yes. The reference warns that older SDKs (software development kits) can stop functioning in production with no code change at all, because Zoom enforces minimum SDK versions.

**How often does that enforcement happen, and is there warning?**
Enforcement is quarterly, and Zoom announces the enforcement windows ahead of time.

**What should be tested each time a release goes out?**
Four critical flows should be validated on every release: launch/init, engagement events, channel open/close, and, for mobile, rejoin.

**Which Smart Embed version should new work target?**
Smart Embed v3 is the forward path in the docs. There is one condition: where an account still shows older embed behavior, the integration should keep version-gated code, that is, code that branches according to the embed version.

**How can the code itself be made less fragile?**
The reference offers three defensive design practices. Feature-detect methods and events, which means checking that they exist before calling them. Place adapters between the application's own domain model and the payloads of the SDK. Do not hard-code assumptions about fields that are optional.